**How do messages flow between my app, the hosted shopping agent and my store's backend in commerce-agents?**

Two links carry the traffic when Anthropic's commerce-agents shopping agent runs on Managed Agents (beta). The first joins your app to the hosted agent: your app sends `user.message` events, and the agent sends back `agent.message` events (assistant text) and `agent.custom_tool_use` events (presentation tool calls that your app executes). The second joins the hosted agent to your own infrastructure. There the agent calls the storefront-mcp-server, which sits over a `StorefrontBackend`, using MCP over HTTPS. The credential for that connection comes from a vault. The hosted agent itself is defined by `agent.yaml`, which sets the model and effort, together with `system.md` and the skills.